Suppose an agent in Claude Managed Agents (beta) has been updated, yet freshly created sessions keep showing the old behavior. One thing to check is whether the application names a fixed version of the agent at session creation. Only sessions that leave the version open pick up what `agents.update()` created. Code that carries a pinned version needs its own edit so that the pin points at the new version.